**Q: If the Compliance API happens to be off when traffic starts on our Enterprise Frontier Safeguards workspace, can I switch it on afterward and get the Transcripts backfilled?**

Don't count on it. With Enterprise Frontier Safeguards (EFS, in beta) on Claude Models on Google Cloud (Anthropic managed), a request sent while the Compliance API is off may lack a Transcript, and turning the API on later doesn't guarantee that one appears. Confirm that it's on before the first request, and leave it on. The **Compliance API** toggle lives on the Claude Console's Compliance page at https://platform.claude.com/data-controls/compliance. If you're partway through configuring the workspace on the Data retention page, open the Compliance page in a separate tab and stay on the unsaved setup.